Platform engineer Lukas keeps a wiki table of his company's Anthropic workspaces, and it is always out of date. He plans a Go dashboard that shows all of them, opens one in detail, and lets him edit it.

The beta `client.Beta.Organization.Workspaces` service in the Anthropic Go SDK has a method for each view. `List` calls GET /v1/organizations/workspaces and returns `*pagination.Page[anthropic.BetaWorkspace]`. `Get` and `Update` share the path /v1/organizations/workspaces/{workspace_id}: `Get` uses GET, `Update` uses POST, and both return `*anthropic.BetaWorkspace`. All three take their own params struct, including `Get`.

```go
// listParams:   anthropic.BetaOrganizationWorkspaceListParams
// getParams:    anthropic.BetaOrganizationWorkspaceGetParams
// updateParams: anthropic.BetaOrganizationWorkspaceUpdateParams
page, err := client.Beta.Organization.Workspaces.List(ctx, listParams)
ws, err := client.Beta.Organization.Workspaces.Get(ctx, workspaceID, getParams)
ws, err = client.Beta.Organization.Workspaces.Update(ctx, workspaceID, updateParams)
```